Before upgrading a computer use agent from Claude Fable 5.1, look at which tool its requests declare, because that model allows a choice that its successors mostly remove. An agent that sends the `computer-use-2025-11-24` beta header and declares `computer_20251124` works on Claude Fable 5.1, but Claude Fable 5.2 and Claude Mythos 5.2 accept that tool on Amazon Bedrock only. The form that all three models support, and the target of the migration, is `computer_toolset_20260801`.